**The MCP connector and the prefix check**

The MCP connector adds a requirement for Claude Platform code that sends thinking blocks back to a model with preserved thinking. The prefix check fails when `tools` changes after Claude produced a thinking block. Following the append-only habits, which are returning assistant turns unchanged, reusing one copy of `system` and `tools`, and adding updates at the end, is not sufficient with the connector. The code must also pin each MCP server's tool list.